**Our Claude API requests carry a product manual, a long list of tool definitions and some large screenshots. Before I refactor anything, can I tell how much trimming is worth?**

Yes. Those three items match the three categories that input hygiene targets: reference material, tool schemas and oversized media. Input hygiene means removing such content from requests or deferring it.

The ceiling, or maximum possible saving, is the share of input spend going to the portion you could really remove or defer. Content that must stay in every request does not count.

Watch for overlap. If the manual also appears in your prompt-caching estimate, the two levers claim the same tokens, and the lower-ranked ceiling has to be reduced so the saving is counted once.